**How does the Contact Center web example in the Zoom plugin for Claude stay in sync when the active engagement changes while the app is open?**

A listener for `onEngagementContextChange` handles that. The "Engagement-Aware State" example registers it through `zoomSdk.addEventListener`:

```javascript
zoomSdk.addEventListener("onEngagementContextChange", (evt) => {
  currentEngagementId = evt?.engagementContext?.engagementId || "";
  if (currentEngagementId) ensureState(currentEngagementId);
  render(currentEngagementId);
});
```

Three things happen on each event. The variable `currentEngagementId`, which tracks the active engagement, is updated from the event payload. If the event carried an ID, `ensureState` runs, creating a default state entry for that engagement when none exists yet. The app then re-renders for that engagement by calling `render(currentEngagementId)`, with no status argument.